**We've shipped Mac apps for years. I assume the Zoom plugin splits a macOS Meeting SDK app into layers partly so signing logic stays off the client. Right, and is there more to it?**

That's right, and it is one of three reasons. The macOS Meeting SDK architecture guide in the partner-built Zoom plugin for Claude (anthropics/knowledge-work-plugins) divides the app into an app shell, a meeting coordinator, an SDK service/controller layer and a backend signing/token service. Its first stated reason is that the split isolates security logic from the desktop client. The second is that it makes controller/delegate ordering explicit. The third, in the guide's words, is that it "Reduces upgrade regression blast radius", so a regression brought in by an upgrade affects less of the app.